**Does an MCP file server have to open up my whole disk?**

*I assumed that giving a model file access over MCP is all or nothing, so I've stayed away from it.*

It isn't all or nothing. The Filesystem server, one of the current official Model Context Protocol (MCP) reference servers, provides secure file operations with configurable access controls. You configure what it may reach. When you set it up for Claude, for instance, you pass the path of the allowed files as an argument after the package name `@modelcontextprotocol/server-filesystem@2.4.1`.

Filesystem is the reference server to choose when a model needs to work with files. Its source is in the `modelcontextprotocol/servers` GitHub repository under `src/filesystem`.